Skills over MCP is a beta feature that Anthropic announced in the Claude changelog on November 24, 2026. It lets an MCP server deliver its own skills alongside its tools, so a server can now bring both. The changelog entry is titled "MCP servers now deliver skills" and carries the Beta label, with Plugins listed as its feature category and Engineering as its department.